A legal operations manager is building a spreadsheet so that requests from people about their personal information stop getting lost between colleagues. She wants to know which columns it needs. The compliance-check skill in Anthropic's Legal Productivity Plugin makes logging the fourth step of intake for these data subject requests and names six items for each entry: the date received, the request type, the requester's identity, the applicable regulation, the response deadline and the assigned handler. Several of them come from the earlier intake steps, which identify the type, identify the regulation and verify identity. A row in her sheet might therefore show an access request under GDPR, the day it arrived, who sent it, when the answer is due and which team member owns it.